The `product-legal` plugin in Anthropic's claude-for-legal repository maintains three things: a practice profile (review framework, risk calibration, escalation matrix), a launch review archive and a marketing claims log. It performs launch reviews, feature risk assessments and marketing claim checks against the company's risk calibration and house framework. Its cold-start interview learns how the user works and writes the result into a plain-text file that the plugin reads every time. Every answer given in the interview can be changed later.